Not all of Tomás's work sits inside Atlassian. As a solutions engineer, he keeps customer notes in Salesforce, shares drafts in Google Drive, discusses fixes in Slack and reviews some code on GitHub, while his tickets stay in Jira. He wonders whether an Atlassian plugin would leave the rest out of reach of his coding agent. Atlassian Teamwork Graph CLI, a plugin for Claude Code in the terminal or desktop, reaches past Atlassian's own products: its listing says it also connects Claude Code to a user's connected third-party data sources, and names Google Drive, Slack, GitHub, and Salesforce as examples. The word "connected" matters, since the listing speaks of "your connected third-party data sources." Tomás installs the plugin and runs `/twg-setup` to sign in with his Atlassian account.